JSON key order and the notation `1` versus `1.0` are both ignored by the preserved-thinking prefix check, the Claude API test that the conversation preceding a replayed `thinking` block is unchanged. These two objects differ only in those ways, so substituting one for the other in an earlier part of the request does not fail the check:

```json
{"a": 1, "b": "x"}
```

```json
{"b": "x", "a": 1.0}
```